Hana administers laptops for a company with many development teams. Some engineers have turned on Claude Code usage reporting and others haven't, so the dashboards show only part of the picture. She wants every machine to report the same way.

The Claude Code ROI guide (anthropics/claude-code-monitoring-guide) recommends managed settings for rolling out telemetry, the usage metrics Claude Code sends, across an organization. The steps are to create a `managed-settings.json` file with the telemetry configuration and then deploy it through an MDM solution or a configuration management tool. Hana can use whichever of those her company already runs.

According to the guide, users then can't disable telemetry, which ensures consistent data collection. For detailed deployment options, the guide points to the Claude Code deployment documentation at https://docs.anthropic.com/en/docs/claude-code/third-party-integrations.